A sales operations lead has spent weeks setting up connectors, skills and plugins in Claude, and he has blocked out an afternoon to rebuild them once his company switches over. He can cancel it. On Claude Enterprise, connectors, skills and plugins carry over to unified Claude, the experience that brings chat and Cowork together.

There is one exception to plan around: some local tools need the Claude desktop app open on the user's computer. If he picks up a task from web or mobile and it depends on such a tool, he should leave the Claude desktop app open on the computer that has the tool.

This applies only where unified Claude is offered. Organizations using zero data retention for Claude Code, the HIPAA-ready configuration, or customer-managed encryption keys don't have it yet.